`xcopy` is the command the Zoom plugin's SDK wrappers guide (anthropics/knowledge-work-plugins) puts in a post-build event for its Windows .NET solution. It copies every `.dll` file from the solution's `sdk\x64\bin` folder, where the Zoom SDK runtime DLLs are kept, into the build output directory.

```batch
REM Copy SDK DLLs to output directory
xcopy /Y "$(SolutionDir)sdk\x64\bin\*.dll" "$(OutDir)"
```